**Q: My plugin already has a skill, but it's not very good. Can the plugin-dev toolkit help me fix it, or is it only for starting fresh?**

It handles both. Anthropic's plugin-dev toolkit includes skill-development, a skill for creating new skills for plugins or improving the quality of existing ones. Its approach is based on the skill-creator methodology, adapted for Claude Code plugins. The trigger phrases that load it include "create a skill", "add a skill to plugin" and "write a new skill" for new work, and also "improve skill description" and "organize skill content", which fit your situation. For examples, it suggests studying plugin-dev's own skills as templates.